`aws-external-anthropic:*` on one workspace ARN, followed by `CallWithBearerToken` on every resource, is the IAM policy for per-customer workspace isolation on Claude Platform on AWS. It restricts a role to a single workspace:

```json
{
  "Version": "2012-10-17",
  "Statement": [
    {
      "Effect": "Allow",
      "Action": "aws-external-anthropic:*",
      "Resource": "arn:aws:aws-external-anthropic:us-west-2:123456789012:workspace/wrkspc_01AbCdEf23GhIj"
    },
    {
      "Effect": "Allow",
      "Action": "aws-external-anthropic:CallWithBearerToken",
      "Resource": "*"
    }
  ]
}
```

The second statement has one job, which is letting the role authenticate with an API key. That action does not bind to a workspace ARN, so the first statement cannot supply it. Drop the second statement when the role uses AWS SigV4 only.